**Keyword lists compared with `context.callAgent()` in email listeners**

A listener in Anthropic's Email Agent Demo often has to decide whether a message is urgent. The demo's listener-creator skill, which writes these event-driven TypeScript listeners, contrasts two ways of deciding and tells Claude to default to the second.

The first way is a hard-coded keyword list, which the skill marks as something to avoid. It describes such lists as brittle and prone to false positives.

```typescript
// const isUrgent = subject.includes("urgent") || subject.includes("asap");
```

The second way hands the decision to `context.callAgent()`, the listener context's method for AI-powered analysis. According to the skill, this gives better accuracy and adaptability. The method takes a `prompt`, a `schema` for the result object, and a `model` chosen from `"haiku"`, `"sonnet"` and `"opus"`.

```typescript
const analysis = await context.callAgent<{ isUrgent: boolean; reason: string }>({
  prompt: `Analyze if this email is urgent:
Subject: ${email.subject}
Body: ${email.body.substring(0, 500)}

Is this email urgent or time-sensitive? Consider context, not just keywords.`,

  schema: {
    type: "object",
    properties: {
      isUrgent: { type: "boolean" },
      reason: { type: "string" }
    },
    required: ["isUrgent", "reason"]
  },
  model: "haiku"
});
```

The two approaches differ in input and output. The keyword line looks only at the subject and yields a true or false value. The `callAgent` version sends the subject together with the first 500 characters of the body, and its schema requires both a boolean `isUrgent` and a string `reason`. For this check the skill picks `"haiku"`, which it calls fast and cost-effective.